Directions about customer sentiment are the prompt-level remedy when a Claude ticket classifier, such as one using `claude-haiku-5-5`, prioritizes a customer's emotion over the underlying problem. They specify when sentiment should be prioritized and when it should not. One example wording is: "Ignore all customer emotions. Focus only on analyzing the intent of the customer's request and what information the customer might be asking for." That text is a sample, so a team can write its own rule.